Every Monday, a gym chain's backend asks Claude for a slide deck summarizing class attendance. The developer currently has Claude return text, then feeds it through homemade code that lays out the slides, and the code breaks whenever the structure changes.

Anthropic's pre-built PowerPoint (pptx) Skill creates presentations and edits slides. It is one of the Agent Skills, which package instructions and resources that Claude uses automatically when relevant.

A Messages API request needs two things to use Skills:

1. An entry in `container.skills` for each Skill, giving its `type` and `skill_id`.
2. The code execution tool.

The tool is required because Skills run in its container, so listing the Skill alone is incomplete. On the Claude API, that runtime has no network access and only pre-installed packages, so the backend supplies the attendance data itself.